**Q: Claude Code on Alpine can't find any files, and searches come back empty. Missing dependency?**

Normally nothing is missing, because Claude Code ships with its own bundled copy of ripgrep, the search tool, and you don't have to install one. Alpine is a known exception: on Alpine and other musl-based systems, the bundled binary can fail, which shows up as files not being found or searches returning nothing.

The fix has two parts. Install a system copy of ripgrep, then set `USE_BUILTIN_RIPGREP=0` so that Claude Code uses the system copy in place of its bundled one:

```bash
apk add ripgrep
export USE_BUILTIN_RIPGREP=0
```